Requests such as "add tests", "test this file/component" or "new spec" call for writing or changing Cypress test code. The Cypress plugin in Claude's marketplace has a skill meant for such requests, one that can produce a new test, update an existing one or fix it. Both end-to-end (E2E) and component tests are within its scope, and the skill is named `cypress-author`.